Shopify is a plugin in the Claude marketplace, listed at claude.com/marketplace/plugins/shopify. Its tagline is "Build, manage, and analyze your Shopify store," and those three verbs describe its scope: creating an online store, running it, and examining how it performs, all from Claude. The listing page has an "Add to Claude" button and refers to the product as Shopify for Claude.